A guitar teacher has never written a contract. He can explain his terms in ordinary sentences: weekly lessons, monthly payment, a day's notice to cancel. He expects to use the same agreement for every new student, with only the personal details changing.

RIA Sign, a Claude marketplace plugin for electronic signing via WhatsApp, gives him two ways to begin. It can draft a contract from a plain-language description, which suits his case, or it can send contract text that the user already has. For the repeat use, the plugin can save reusable contract templates with placeholders, which are blanks that each signer fills in when signing. The teacher describes his terms, saves the agreement as a template with placeholders for the student's details, and sends it to each new student, who completes the blanks while signing.